`cache_control` breakpoints with different TTLs (cache lifetimes) may coexist in one Claude API request under an ordering constraint. Entries with the longer TTL must come before entries with the shorter one. With the two durations that Claude prompt caching offers, this means a 1-hour entry, marked `"ttl": "1h"`, has to appear ahead of any 5-minute entries in the prompt.